**I assumed a Compliance Access Key I create in claude.ai automatically sees all of our organizations. Is that wrong?**

Yes, that assumption is wrong. A new Compliance Access Key, the key type that owners create for Anthropic's Compliance API, covers one organization unless you create it at admin.claude.com. The key's access is set at the moment it is created, so decide which organizations it must cover before you make it. There is also a condition on who can have these keys at all: they are available only to organizations that are part of a Claude Enterprise tenant. A standalone Claude Console organization on the Claude API, which has no parent organization, creates an Admin API key instead.